`--scope project` makes Claude Code's `claude mcp add` command write a Model Context Protocol (MCP) server to `.mcp.json` in the project root, which is how a server is shared with a team:

```bash
claude mcp add --scope project --transport http claude-code-docs https://code.claude.com/docs/mcp
```

After running it, commit `.mcp.json` to version control. A teammate who clones the repository and starts Claude Code is prompted to approve the server, and once they approve, it connects for them as well.